Readers of a consumer-electronics buying guide ask its chatbot about gadgets launched in the summer of 2026, and the answers from Claude Opus 4.8 are thin. The developer is puzzled, since the model was released on May 28, 2026.

Release date is the wrong number to check. The useful one is the reliable knowledge cutoff, meaning the date through which a model's knowledge is most extensive and reliable. For Claude Opus 4.8 that is Jan 2026, the same month as its training data cutoff.

Newer models reach later. Claude Fable 5.2 and Claude Haiku 5.5 have a reliable knowledge cutoff of Jun 2026, while Claude Opus 5.6 and Claude Sonnet 5.6 extend to Oct 2026. For launches across the whole summer of 2026, those last two are the models whose cutoff covers the period.